**Q: Why are the Claude for Manufacturing HTML pages built on CSS variables instead of putting color codes on each component?**

The plugin's artifact style guide makes every color and font a CSS custom property, which it calls a design token, and components never carry a literal hex value. The stated reason is that one override point then recolors the whole page correctly. Hex values appear only where tokens such as `--paper-raised` and `--line` are defined, and components refer to them by name. The guide's panel style shows the pattern:

```css
.panel {
  background: var(--paper-raised);
  border: 1px solid var(--line);
  border-radius: 4px;
  padding: 1.5rem;
}
```